Claude is more powerful when it can work directly in the systems a person already uses, such as the mail it reads to build a `/my-voice` writing profile in Claude Cowork. Permissions and access remain under that person's control. Access is set up tool by tool: for every tool Claude should use, the person adds a connector.